**400, 401 and 403 from the Claude Academy enrollments endpoint**

These three errors from the Admin API's `GET /v1/organizations/academy/enrollments` each point at the key.

| Error | Cause |
| --- | --- |
| 400 `this endpoint is not supported for this organization type` | The key belongs to an organization that isn't Claude Enterprise. |
| 401 | The key isn't an Enterprise Admin API key, was disabled or deleted, or was sent only in part. |
| 403 `Missing required scopes. Got: {scopes} Needed: {scopes}` | The key has no `read:academy` scope. |